**Risk register: relying on sign-out in a Claude Enterprise incident plan**

This register covers the Admin API's beta endpoint `POST /v1/organizations/users/{user_id}/sign_out`, which signs a Claude Enterprise member out on all browsers and devices.

**Risk 1: sign-out is treated as a block.** The member keeps seat and role and can sign in again right away. *Mitigation:* use it for a lost or stolen device, a security incident, or an investigation that precedes a removal decision. To keep a person out, remove them, or disable their identity provider account if the organization requires single sign-on.

**Risk 2: a blocked person is misreported or returns.** A disabled identity provider account stops new sign-ins, yet the person stays in the member list. A removed member whose identity provider account is active can be added back by automatic provisioning at the next sign-in. *Mitigation:* check both systems.

**Risk 3: the installed tooling lacks the endpoint.** *Mitigation:* when the SDK or `ant` CLI version doesn't have it, send the `POST` over HTTP with no body and the header `anthropic-beta: admin-user-sign-out-2026-10-08`. Omitting the header yields a 400 that names the value. Versions that have the endpoint add the header automatically.

**Risk 4: no key exists during the incident.** *Mitigation:* an owner opens the Members page at https://claude.ai/admin-settings and chooses **Sign out everywhere**. That ends the same sessions, trusted devices and OAuth tokens and removes the same push-notification registrations.

**Risk 5: the affected account is the acting owner's.** The Members page action can't target one's own account. *Mitigation:* the owner signs out their own sessions from their claude.ai account settings.